To stop a restored self-hosted Claude Managed Agents server from repeating what a workflow already did, act before any server starts. Every dynamic workflow run left open at backup time picks up again on startup, for backups taken on 0.20.0 or later. With all servers still down, list the runs and end those that shouldn't go on, using `cma-server sched`.